To help Claude tell fresh memories from stale ones, Claude Code began attaching last-modified timestamps to memory files in version 2.1.75. Where auto-memory is stored had become configurable one release earlier. A user who wants auto-memory kept in a custom directory can, since Claude Code 2.1.74, specify it through the setting named `autoMemoryDirectory`.